Not every stored value for Claude in Slack can be returned to inheritance by API request. One that can't controls how Claude takes part in a channel, and it is called the reply mode. Another is an environment picked by an organization owner in claude.ai and available to only some members, known as a restricted runner pool. Setting either stored value to `null` makes the Claude Tag API (a beta for Claude Enterprise organizations only) answer with a `400` error.